Reading, modifying and duplicating content, and uploading an image, each have a tool named for them: `content_read`, `content_modify`, `content_duplicate` and `content_image_upload`. These are the four tools whose names begin with `content_` in the Claude marketplace listing for the Superhuman Docs plugin, which connects Claude with Superhuman Docs.